**Q: Is there a common skeleton for the client script in the `build-mcp-app` widget templates, or does every widget wire itself up differently?**

They share one pattern. In the widget templates of the `build-mcp-app` skill, part of the `mcp-server-dev` plugin in anthropics/claude-plugins-official, the script lives in a `<script type="module">`. It takes `App` from `globalThis.ExtApps` (the inlined `@modelcontextprotocol/ext-apps` bundle), creates an instance with a name and version, and assigns `app.ontoolresult`, the handler that receives the tool's result and parses the JSON in `content[0].text`. After the handler is set, it calls `await app.connect()`. The picker's version, with rendering trimmed:

```html
<script type="module">
/*__EXT_APPS_BUNDLE__*/
const { App } = globalThis.ExtApps;
(async () => {
  const app = new App({ name: "Picker", version: "1.0.0" }, {});

  app.ontoolresult = ({ content }) => {
    const { items } = JSON.parse(content[0].text);
    // render items
  };

  await app.connect();
})();
</script>
```